A limit increase or workspace rate limit that covers Claude Sonnet 5.6 on the Claude API covers Sonnet 5.5 as well, since the two draw on the same per-minute request, input token, and output token limits. Claude Opus 5.6 and Opus 5.5 are paired in that way, as are Claude Fable 5.1 and Fable 5. A four-model pool also exists for Claude Opus 4.8, 4.7, 4.6, and 4.5 (the last is deprecated on the Claude API), and it is labeled Claude Opus 4.x.